# Migration plan: from manual reads to an automated workload

A team on Claude Platform has been reading flagged messages by hand whenever Anthropic sends a Safety Case. It now wants a workload to do the reading through the Safety Cases API (beta) with the Python SDK. Speed is the motive: a flagged message expires at most 28 days after its own `created_at`, possibly sooner, and an open case doesn't extend that.

**Step 1: create the federation rule.** Workload Identity Federation is how a workload gets the access token for these reads. In the Claude Console, create a rule with the `flagged_messages:read` scope and match it to one exact workload identity.

**Step 2: check the service account's role.** The service account on the rule needs the admin role too.

**Step 3: clean the environment.** Remove `ANTHROPIC_API_KEY` and `ANTHROPIC_AUTH_TOKEN` from the workload, along with any other variable that overrides the token.

```bash
unset ANTHROPIC_API_KEY ANTHROPIC_AUTH_TOKEN
```

**Step 4: keep the client free of keys.** The code stays the same as it was under CLI sign-in. `anthropic.Anthropic()` takes no key argument, because the SDK obtains the token from the federation settings.

```python
import anthropic

client = anthropic.Anthropic()

item = client.beta.compliance.review.items.retrieve("msg_01XFDUDYJgAACzvnptvVoYEL")

print(item.to_json())
```

**Step 5: feed it real IDs.** Replace the sample ID with each `item_id` in the Safety Case's `transcripts` list. Every successful call returns a `compliance_review_item`, which contains the message and the sender as Anthropic recorded it. Store that result right away.